**Q: For my struggling group I'd usually swap in an easier passage and tell them the gist first. I assume Claude's differentiation skill counts that as good scaffolding?**

It counts both moves as failures. The ELA reference of Anthropic's `k12-lesson-differentiation` skill lists five failure modes to avoid with below-level students:

- Substituting an easier text, passage or writing prompt, which removes grade-level engagement.
- Reducing the writing purpose, such as argument to summary or multi-paragraph to single sentence, when the standard requires the original form.
- Pre-filled graphic organizers that leave only a blank for the final answer.
- Telling students what the text is about before they read, which it calls comprehension-revealing prereading.
- Sentence starters that answer the task.